To put a User into an RBAC Group through the Claude API, a Claude Enterprise organization sends a POST request to the group's `members` path, `/v1/organizations/rbac_groups/{rbac_group_id}/members`. That operation is named Add RBAC Group Member, and it belongs to the beta organization endpoints. Organizations that are not Claude Enterprise organizations have no access to it. One exception applies within Enterprise as well: groups provisioned by an identity provider (source type `"scim"`) do not accept membership changes via the API.